**Fetching webhook logs from Zoom Video SDK**

Webhook logs for Zoom Video SDK are retrieved from the same `/videosdk/report/` path family as the usage reports:

```
GET https://api.zoom.us/v2/videosdk/report/webhook_logs
```

Searching for this call by the `vsdkReport` prefix will miss it. Four of the five Video SDK Reports operations carry that prefix in their IDs, and this one is the exception. The endpoint inventory in the partner-built Zoom plugin (anthropics/knowledge-work-plugins) summarizes it as "Get webhook logs" under the operation ID `getWebhookLogs`.